**Detecting that Claude wants a tool before it answers**

An application that passes tools to Claude needs to know whether a reply is the finished answer or a request to run something. In the Claude Cookbook calculator recipe of April 3, 2024, which uses the Anthropic Python SDK and configures `claude-opus-4-1`, the question "What is 15910385 divided by 193053?" did not get a quotient in the first reply. Claude asked for the calculator instead, and this line reported that:

```python
print(f"Stop Reason: {message.stop_reason}")
```

It printed `Stop Reason: tool_use`. The indicator of a pending tool call is therefore `stop_reason` with the value `tool_use`.